**Claude Code 2.1.327: long replies on unrecognized models**

Claude Code 2.1.327 improved how long replies are handled on unrecognized models, meaning models that Claude Code does not recognize. When such a reply is cut at 32,000 output tokens, it now continues with a limit of 128,000. The release lists this improvement for unrecognized models specifically.